To keep a fantasy football advice bot answering on match days, its developer wrote a loop that retries Claude calls in one AWS region after another. The bot's data can be processed anywhere, and the budget is tight.

Amazon Bedrock's `bedrock-runtime` endpoint offers this kind of routing through global endpoints, the option Anthropic recommends. A global endpoint dynamically sends each request to a region with available capacity, which provides maximum availability and uptime, and it carries no pricing premium.

Selecting it takes one change: add the `global.` prefix to the base model ID, as in `global.anthropic.claude-opus-4-6-v1` for Claude Opus 4.6. Endpoint types differ by model, so the developer should confirm that the chosen model offers a global one.

Since routing is dynamic, global endpoints work best where data residency is flexible. Applications with residency or compliance requirements need regional endpoints instead.